**My `autoMode` block in settings.local.json is ignored**

*I've kept my auto mode configuration in the project's `.claude/settings.local.json` for ages, and I'm sure that's the right place for personal settings. After updating Claude Code it has no effect. Is this a bug?*

No, that location stopped working on purpose. With version 2.1.207 (July 11, 2026), Claude Code's auto mode quit reading the `autoMode` setting from `.claude/settings.local.json`, which is a repo-resident file, meaning it sits inside the repository. The supported home for `autoMode` is `~/.claude/settings.json` in your home directory. Cut the `autoMode` entry out of the project's local file, paste it into `~/.claude/settings.json`, and auto mode will read it from there.